The general counsel of a growing company manages lawyers who do very different jobs, from reviewing vendor contracts to handling lawsuits, and she doubts that one general tool suits them all. Anthropic's view in its "Claude for the legal industry" release was that legal work looks different depending on the seat, so it released 12 practice-area plugins for Claude, each built around a specific legal role. A plugin packages the tasks that lawyers run most often. The 12 are Commercial Legal, Corporate Legal, Employment Legal, Privacy Legal, Product Legal, Regulatory Legal, AI Governance Legal, IP Legal, Litigation Legal, Law Student, Legal Clinic, and Legal Builder Hub. She can download them from the Legal Marketplace and match each lawyer to the relevant one.